A wedding planner named Lucía connected her scheduling service to Claude, and the vendor promised built-in guidance for drafting event timelines. Her chats never pick it up, even though she pays for a Max plan.

The guidance is a skill served from the vendor's MCP server with Skills over MCP, and some Claude chats don't load such skills even on an eligible plan:

* Chats outside the unified Claude experience, which combines chat and Cowork. If the message box offers a choice of **Chat** or **Cowork**, the account doesn't have it.
* Chats without a supported model, and most chats with **Auto** selected in the model picker.
* Chats in an organization with a compliance setting such as HIPAA.

Lucía's message box shows no **Chat** or **Cowork** choice, but her model picker is on **Auto**. Selecting a supported model instead removes that obstacle.